Code ported between Claude SDKs spells the beta thinking-binding fields differently by language. C# and Go developers write `BlockBinding`, `PrefixMismatchBehavior` and `InputTransformations`, with a capital first letter. Java and PHP developers start in lowercase: `blockBinding`, `prefixMismatchBehavior` and `inputTransformations`. Each set maps to the Claude API's `block_binding`, `prefix_mismatch_behavior` and `input_transformations`, which set the handling of thinking blocks that fail the preserved-thinking prefix check and report the blocks that were dropped.